**Speak to the advisor, not about it**

A sentence like "the advisor should keep its plans short" describes the advisor in the third person, and such descriptions are followed much less reliably than an instruction addressed to it. System prompts and user messages reach the advisor model as quoted context about what the executor model is doing. In Anthropic's tests, the best result came from a user-message line: `(Advisor: please keep your guidance under 80 words. I need a focused starting point, not a comprehensive plan.)` This technique applies to the advisor tool, type `advisor_20260301`, in beta on the Claude API.